**Timeline of a launch-your-agent session**

The launch-your-agent skill for Claude Code, from Anthropic's repository of the same name, guides a founder through building an agent on Claude Managed Agents (CMA). These are the moments it is designed around, in rough order.

1. **Opening.** The skill offers a couple of warm sentences, 2–3 archetype examples and an open question. Caveats and guardrails wait until they matter.
2. **First answer.** The founder gets one open follow-up and room to explain before any suggestions or menus appear.
3. **Interview.** Topics come one cluster at a time. Enumerable choices go through AskUserQuestion menus, and no turn carries more than one open-ended question.
4. **Credential heads-up.** Once an API key, connector token or webhook is inevitable, the skill says where to get it and stages everything keyless in the meantime.
5. **Brief.** Before building, the skill reads back a "CMA-shaped brief" made of a primitives table, a v1/v2 section and an eval table. The founder approves it via AskUserQuestion.
6. **Handover.** The skill checks the shell environment first. Failing that, it pre-creates `my-agent/.env` (chmod 600, gitignored), and the founder pastes the key there or exports it in their own terminal. A key never goes into chat, and one that touches a transcript is rotated.
7. **Launch and eval.** The founder's real past cases are the golden set. Case 1 is the build input, the others are held back, and the rubric grades each run.
8. **Close.** Phase 4 finalizes NEXT-DIRECTIONS, the versioned list of upgrades, and calls the companion skill `/wrap-up`, which handles the overview refresh, primitives recap, run log, tailored extensions and hygiene sweep.